The MCP connector (beta, Messages API) makes a Model Context Protocol server's tools available to Claude, and a supported model such as `claude-opus-5-6` calls one when the user's request maps to the capability that the tool describes. The match may be explicit, as in "search Jira for open bugs". It may also be implicit, as in "what's blocking the release?" while a Jira server is attached. A developer can use the system prompt to steer how readily those calls happen.